For Claude to download Gmail attachments under an allow-by-name policy, naming the download tool alone is insufficient, because the rule for `get_message` applies to downloads as well. The case arises in Claude Desktop on third-party inference, version 19.56994.0 or later, when the managed Gmail MCP server's `toolPolicy` maps the wildcard `"*"` to `"blocked"`. Such a policy needs both `download_gmail_attachment` and `get_message` among the allowed tools.